Suppose the cart service is throwing errors, yet nobody has shipped anything around the time the errors began. A platform engineer trying Anthropic's "Ship Your First Managed Agent" workshop (anthropics/cwc-workshops) asks where the agent should look when there is no release to blame.

The workshop's `incident-triage-runbook` skill handles this as step 5. If no deploy lines up with the incident, the paged service may be a victim of a problem elsewhere in the fictional e-commerce stack. The agent first checks the `db_pool_utilization` metric across four services: checkout, cart, auth and inventory. It then checks the upstream dependencies, which are `db-primary`, `db-inventory` and `idp.internal`. The stated aim of both checks is to "Find what moved first." The runbook says the service "may" be a victim, so the agent has to establish that from these checks.